**What a support agent keeps after its history is summarized**

Partway through a ticket queue, a Claude support agent's context may hold which tickets were done, how they were categorized and prioritized, which teams received them, their outcomes and overall progress, but no longer the full text of knowledge base articles, the complete replies it drafted or its detailed classification reasoning. The Claude Cookbook described that outcome in November 2025 for a Python SDK ticket workflow. It illustrates the information loss trade-off of context compaction, in which some details are compressed or omitted whenever history is swapped for a summary.